Preventing new risk, resolving existing findings faster, prioritizing what matters, and demonstrating measurable security progress are four things that one Claude marketplace listing says its product helps teams do. By the listing's account, the users span a range with a single developer fixing an issue at one end and a security leader running an AppSec (application security) program at the other. The product described this way is Mend AppSec MCP.